**`tunnel_certificate_added` and `tunnel_certificate_revoked`**

`tunnel_certificate_added` and `tunnel_certificate_revoked` are two activity types returned by the Claude Compliance API endpoint `GET /v1/compliance/activities`. The first records that an inner-TLS CA certificate was added to a tunnel, and the second records that one was revoked from a tunnel. The two objects, `TunnelCertificateAdded` and `TunnelCertificateRevoked`, both include the string fields `certificate_id` and `tunnel_id`. Each may also carry `certificate_fingerprint`, which is optional and nullable.